Rashid's team reaches Claude through a company proxy. They use Claude Code's auto mode with `permissions.blockReadsOutsideWorkingDirectories` on (v2.1.257 or later), and they still get asked about `cat` commands that a friend on a direct API connection never sees.

On a cloud provider, an LLM gateway or proxy, or the Claude apps gateway, or with no server-side review, Claude Code can still prompt for file-reading commands and for commands that the shell parser can't trace. The classifier, the model that reviews actions in auto mode, can review a recognized file-reading command instead when both conditions hold:

- The command runs in a sandbox that enforces the read block.
- `sandbox.autoAllowBashIfSandboxed` is `true` in user settings, managed settings, or the settings passed with `--settings`.

Rashid needs the key in one of those three places. This classifier route covers recognized file-reading commands only.